An application that starts Claude Managed Agents sessions needs IDs, such as those of its agent and environment. When those resources live in Terraform, `output` blocks hand the values over, for example `output "agent_id" { value = anthropic_beta_agent.assistant.id }` and `output "environment_id" { value = anthropic_beta_environment.dev.id }`. This handoff exists because session creation is outside what the beta Anthropic Terraform provider does. Application code starts sessions, or a scheduled deployment starts them.